# Questions to Settle Before Adding the Modal Connector to Claude

**What is being added?** The Modal connector is listed in the Claude marketplace on claude.com. It gives Claude direct access to work with your Modal workspace. The listing presents Modal as a place to train models, build agents, and serve AI applications at scale.

**How far does Claude's access reach?** It reaches the workspace and the environments you authorize when you sign in. Everything Claude does through the connector is scoped to that authorization, so the choice you make at sign-in sets the boundary.

**Who pays for the usage?** The Modal workspace you authorized is billed for it.

**Can Claude see what is already running?** Yes. Claude can list your Modal apps, and it can check on running function calls and on Sandboxes, which are one of Modal's named resources.

**Can Claude look things up about Modal during a task?** It can search the Modal docs while it works.

**Which tools come with the connector?** There are six:

1. `modal_docs_fetch`
2. `modal_docs_list`
3. `modal_docs_search`
4. `modal_environment_info`
5. `modal_exec_bash`
6. `modal_exec_python`

**What should you decide first?** Pick the Modal workspace and environments before signing in. That one decision determines both where Claude can operate through the Modal connector and which workspace receives the bill.